**My company routes outbound traffic through a gateway. How do I point the Anthropic Java SDK at it, and can ops change that without a rebuild?**

Set the base URL. In code, use the builder method `baseUrl()`. Outside code, use the system property `anthropic.baseUrl` or the environment variable `ANTHROPIC_BASE_URL`, both of which `fromEnv()` reads. If you set nothing, the client uses `"https://api.anthropic.com"`.

The two credential options come in the same three forms, but neither has a default value:

- API key: `apiKey()`, `anthropic.apiKey`, `ANTHROPIC_API_KEY`
- Access token: `authToken()`, `anthropic.authToken`, `ANTHROPIC_AUTH_TOKEN`

For ops-controlled settings, build the client this way and export `ANTHROPIC_BASE_URL` in the deployment:

```java
AnthropicClient client = AnthropicOkHttpClient.fromEnv();
```